**Q: I need to pitch MCP to my team in a couple of sentences. What's the main payoff for our Claude project?**

Model Context Protocol (MCP) comes down to who does the work of creating and maintaining tool implementations. When you use an existing MCP Server, a wrapper around an outside service that holds pre-built tools, that work belongs to its author and not to your team. The key benefit is access to sophisticated integrations without building and maintaining all that code yourselves. Claude still gets the power of tool use, meaning it can call those tools, and your development overhead is much lower. GitHub makes a good example for the pitch, since covering its repositories, pull requests, issues, and projects by hand takes a very large number of schemas and functions.